**Does `subject_prefix` take a role name or something longer?**

*I put just `etl-runner` in my Claude federation rule, since that's the IAM role's name. A teammate says that's the wrong value. Who's right?*

Your teammate. With Workload Identity Federation, the federation rule compares `match.subject_prefix` against the token's `sub` claim. For a token issued by AWS STS `GetWebIdentityToken`, that claim carries the full ARN of the IAM role that made the call, not the bare name. The shape is `arn:aws:iam::<account>:role/<role-name>`, so the account number belongs in it as well. Assuming account 123456789012, your `match` object would read:

```json
"match": {
  "subject_prefix": "arn:aws:iam::123456789012:role/etl-runner",
  "audience": "https://api.anthropic.com"
}
```